`run_turn` and `make_options` are the entry points for using `shopping_agent_sdk`, the Claude Agent SDK runtime of the shopping agent in `anthropics/commerce-agents`, from code. `make_options` returns the options and a toolset; its `backend` defaults to the mock. `run_turn` sends a message through a `ClaudeSDKClient` and returns a result with `text` (the reply), `ui` (component and payload items to render) and `tool_calls` (tool names in call order).

```python
from claude_agent_sdk import ClaudeSDKClient
from shopping_agent_sdk import make_options, run_turn

options, toolset = make_options(backend=MyStorefrontBackend())
async with ClaudeSDKClient(options=options) as client:
    result = await run_turn(client, "I need a tent for two people", toolset=toolset)
```